An alert at a ticketing company fires most mornings, claiming that the daily sales recap scheduled in Cowork did not run. The check looks for a cloud session created today, and often there is none.

A run of a Cowork scheduled task does not always open a session. It can start a new one or continue an existing one. In the Compliance API's remote session list (`GET /v1/compliance/apps/sessions/remote`, for Claude Enterprise organizations), a continued session keeps its `created_at`, which marks when the session began and not when the run took place. A `created_at.gte` bound set to today can therefore miss it.

The continuing run also leaves `scheduled_task_id` unchanged; that field holds the ID of the task whose run started the session. The developer should stop treating new rows, or either field, as a count of runs.